The advisor pattern pairs two Claude models: a cheaper executor runs the loop and consults a frontier model on hard decisions. It pays when the capability gap between the two is wide and the executor actually consults. Advisor is one of exactly two measured shapes in which two models can beat one, the other being the orchestrator, where a frontier model plans and delegates bulk work to cheaper workers. Both are architecture changes and need to be validated as such.